**Q: I have my Zoom Account ID, Client ID and Client Secret. What request turns those into a token?**

For a Server-to-Server OAuth app, send a POST to `https://zoom.us/oauth/token`. The Zoom plugin's Authentication Guide, in Anthropic's `knowledge-work-plugins` repository, shows the call this way:

```bash
curl -X POST "https://zoom.us/oauth/token" \
  -H "Authorization: Basic $(echo -n '{clientId}:{clientSecret}' | base64)" \
  -H "Content-Type: application/x-www-form-urlencoded" \
  -d "grant_type=account_credentials&account_id={accountId}"
```

The Client ID and Client Secret are joined with a colon, base64-encoded and sent in the `Authorization: Basic` header. The Account ID goes in the form-encoded body as `account_id`, next to `grant_type=account_credentials`. The content type is `application/x-www-form-urlencoded`.